**Untrusted `url` sources as a leak path**

Image and document URLs in messages from untrusted sources are a data-leak risk on a self-hosted Claude Managed Agents server. The address itself can carry data to the site that it names, and the Claude API can load it from any site. Your server's web and MCP settings have no say over these loads, and disabling web tools doesn't stop them. Check such URLs before the message goes to a session.